Imagine an organization with two SPIRE deployments, one issuing IDs under `spiffe://prod.example.com/` and one under `spiffe://staging.example.com/`, both calling the Claude API. Each trust domain signs with its own keys and runs its own OIDC Discovery Provider. A rule matching production SPIFFE IDs should be bound to the production registration, and a rule matching staging IDs to the staging one. In Anthropic's Workload Identity Federation, those registrations are two separate federation issuers.